**CrowdStrike Falcon Foundry: an overview of the plugin**

CrowdStrike Falcon Foundry is a plugin listed in the Claude plugin marketplace on claude.com. It supplies development skills for building cybersecurity applications on the CrowdStrike Falcon platform. Seven areas fall within its scope: UI development, collections, functions, workflows, API integration, security patterns and debugging workflows.

Work starts from a natural language prompt. A developer describes the app that they want, and, according to the marketplace listing, Claude scaffolds the entire app with the Foundry CLI, the command-line tool for Falcon Foundry. Where the app integrates with an API, Claude imports an OpenAPI spec for it. Claude also models the schemas for the app's collections.

Several parts of an app are tied to a particular format or language. Workflows for Falcon Fusion SOAR are created in YAML. Serverless functions are written in Go or Python. UI pages are built in React or Vue and use the Falcon Shoelace design system. One prompt can therefore lead to work in several technologies, such as a YAML workflow, a Python function and a Vue page.

The plugin organizes this knowledge into ten specialized skills. Together they span the full app lifecycle, which begins at scaffolding and runs through deployment and end-to-end testing. Every one of the ten includes reference implementations drawn from CrowdStrike's open-source sample apps.